**Briefing: where Adspirer Search Ads waits for approval**

**Subject.** Adspirer Search Ads is a Claude plugin from Adspirer that works on Google Ads and Microsoft Advertising campaigns. Its marketplace listing attaches an approval condition to several components and marks one command as read-only.

**Read-only reporting.** The `/performance-review` command produces a scorecard for campaigns on both platforms, measured against the previous period. It names the top problems and next actions, and it is read-only.

**Proposals held for approval.** The `/wasted-spend` command goes a step further. After finding spend that is not converting, such as search terms, keywords and campaigns, it proposes fixes, and those fixes are applied only once the user approves them.

**Ad copy.** Updates from the `adspirer-search-creative` skill are approval-controlled. This skill writes and refreshes search-ad copy for Google and Microsoft, drawing on brand evidence and keeping to supported formats.

**Coordination.** The `adspirer-search-agent` skill coordinates Google and Microsoft paid-search tasks, preserves brand context, and routes work to the focused Adspirer skills. It does so with approval before changes.

**The agent.** A separate component with a similar name, `adspirer-search-advertising-agent`, is the plugin's agent. Its work is researching paid-search opportunities and competitor ads, planning Google and Microsoft campaigns, and analyzing connected search advertising. The listing states that it operates "with explicit approval for changes."